`xhigh` effort on Claude Fable 5.2 is reserved for the hardest long-running coding and agentic work, and only where you have measured a gain from it. Effort sets how much the model thinks, how many tool calls it makes, how long turns last, and how many tokens are spent. On Anthropic's internal coding evaluations, `xhigh` lifted scores slightly while consuming many more tokens, so confirm the benefit on your own evals before choosing it.